**Does a driver ever receive overlapping calls from its toolset?**

A turn containing a click, some typing, and a screenshot for the same desktop is worked through one call at a time, never simultaneously. The same holds for several actions aimed at one browser. Developers cannot turn this off. It is a fixed limitation of the browser toolset and the computer toolset, which are in beta in the Claude Python and TypeScript SDKs, and it applies to the calls on each single toolset.